Some architectures keep Google access tokens at a proxy that adds them to outgoing requests. An application behind one, calling Claude Models on Google Cloud (Anthropic managed), can have the SDK client leave out the `Authorization` header. Any token provider or Google credentials object must then be removed from the client setup, because the combination isn't allowed. Rust expresses this as `.auth(Auth::None)`, C# as `GoogleCloudClientOptions.SkipAuth`, Java as `.skipAuth()`, Go as `SkipAuth`, TypeScript and PHP as `skipAuth`, and Python as `skip_auth`.